**Consistency checks behind `axt-verify` exit status `1`**

`axt-verify`, which verifies the Access Transparency transparency log (beta), compares events across runs and within a run. It exits `1`, a verification failure, in three such cases. First, an event inside the run's window differs from an earlier run's record: other leaf bytes, another index, or a missing index where one existed. Second, an event remains pending (its index lies beyond the latest checkpoint) 24 hours after the run first saw it. Third, one activity `id` shows up at two indices, or twice at one index with different content, in a single run or a single `events FILE` input.